Over lunch, two developers of a comic-book inventory bot disagree. One believes that running the agent's tools and saved notes on their own hardware changes every data-handling label the service carries, and the other doubts it.

For HIPAA, the doubter is right. Claude Managed Agents (beta, header `managed-agents-2026-04-01`) is not eligible for HIPAA, and this applies to all of its sub-features. That includes memory stores in self-hosted sandboxes, where your own worker process downloads the stored notes and syncs changes back.

Zero data retention (ZDR) differs slightly. Managed Agents is not eligible for it either, except for self-hosted Managed Agents under Legacy ZDR. Sessions are stateful resources whose transcripts persist until you delete them.

Both statuses cover these endpoints:

- `/v1/agents`
- `/v1/sessions`
- `/v1/environments`